A merchant agent built on the anthropics/commerce-agents reference packages can run its delegate, a second model call such as the built-in `run_analysis`, on a model chosen separately from the one that runs the turn loop. If the setting is `None`, the delegate falls back to the turn-loop field `model`. That setting is `analysis_model`, on `MerchantAgentConfig` in `merchant_agent/config.py`.